**Q: I'm writing a custom agent for Claude Code and want certain tools to be off-limits to it. Is there a field for that? And when did stop hooks that use a prompt appear?**

The field is `disallowedTools`. Claude Code 2.0.30 added it to custom agent definitions, and Anthropic's changelog gives its purpose as explicit tool blocking.

Prompt-based stop hooks were added in that same release, 2.0.30. They were extended later: Claude Code 2.0.41 added a `model` parameter to prompt-based stop hooks, allowing users to specify a custom model for hook evaluation.